**Am I right that having the most advanced AI isn't what decides who copes best with AI-accelerated attacks?**

That matches Anthropic's view. Its guide "Zero Trust for AI agents" holds that the organizations best positioned for this shift will not necessarily be the ones with the most advanced AI. It names two traits that the best-positioned organizations will have. Their fundamentals will be strong enough that AI-assisted scanning finds fewer bugs in the first place. Their agent deployments will have been "architected for breach from day one." Note the word "necessarily": Anthropic doesn't dismiss advanced AI, and the same guide says defenders who adopt frontier AI tools find and fix bugs faster.